**Q: How do I tell from the response that Claude wants to call my function?**

Look for a `tool_use` content block. When a Claude API request defines client tools in the `tools` parameter, the response may include blocks with four fields: `type`, `id`, `name` and `input`. Suppose you defined a `get_stock_price` tool that takes a `ticker` string and asked "What's the S&P 500 at today?". The response might contain:

```json
[
  {
    "type": "tool_use",
    "id": "toolu_01D7FLrfh4GYq7yT1ULFeyMV",
    "name": "get_stock_price",
    "input": { "ticker": "^GSPC" }
  }
]
```

The `name` tells you which tool to run, and `input` holds the arguments, in the shape that your tool's `input_schema` describes. Keep the `id`, because your `tool_result` block refers to it.